**Archive versus change: two actions on the operator service account**

Archiving and changing are two things that can happen to a Linked billing app's operator service account, the only account that can bill linked customers. Linked billing is in beta on the Claude API.

| | Change | Archive |
| --- | --- | --- |
| Billing | The new operator can still bill, unless operator-only authentication is turned off | Nothing bills as the app until it has a new operator |
| Who links again | Only customers whose tokens the back end uses | Every customer, after being unlinked |

The archive is the more damaging action.